Summarizing an uploaded report takes a single user message in which the file reference and the instruction appear side by side. The upload happens through the Claude Files API, while the question travels through the Messages API. With the Anthropic Rust SDK, where `file` holds the upload result, the message is assembled by `MessageParam::user`, wrapped by `MessageCreateParams::new` and sent by `client.messages().create`:

```rust
let question = MessageParam::user([
    DocumentBlockParam::from_file_id(&file.id).into(),
    ContentBlockParam::text("Summarize the findings in three sentences."),
]);
let params = MessageCreateParams::new("claude-opus-5-6", [question], 16000);
println!("{}", client.messages().create(params).await?.text());
```